Pulling the cloud transcripts of a few named people takes two steps in a Claude Enterprise organization. First, call the List organization users endpoint to get their user IDs. Second, use those IDs to narrow the list of sessions that ran in Anthropic-managed cloud environments, such as Cowork sessions begun on claude.ai web. That list belongs to the Compliance API's remote session endpoints, a read-only family at `/v1/compliance/apps/sessions/remote`. The local session list, for sessions on users' machines, cannot be narrowed this way.